**Covering 35+ Zoom SDK features with a single recipe**

More than 35 features of the Zoom Windows Meeting SDK are said to be reachable with nothing beyond the SDK headers and one three-step recipe, because each feature is built the same way. The developer first gets a controller, following the singleton pattern, then implements an event listener, following the observer pattern, and finally registers it and uses the feature. This claim comes from zoom-meeting-sdk-windows, a skill in the partner-built Zoom plugin for Claude, published in Anthropic's knowledge-work-plugins repository on GitHub.